Hannah is partway through refactoring a booking system on her own branch. She has made several architectural decisions that Claude Code should remember while she works, but her teammates are still on the old design, and she does not want her half-finished plans steering their sessions.

The local CLAUDE.md is made for this. CLAUDE.md is the guidance file Claude loads at launch, and its local location holds personal notes for one repository only. Git ignores it, so it stays hers.

The other locations fit less well. The project file is checked into the repo and would affect the whole team, while the user file would carry the notes into every project on her machine. Hannah writes the decisions in the local file, and Claude loads them along with the managed policy, user and project files.